Marcus manages the Claude organization for one subsidiary of a construction group. The group recently enrolled in Claude's centralized management with a Claude Enterprise organization, so a parent organization now sits above his. A key that worked across all the group's organizations has been disabled, and Marcus has two questions: can he switch it back on, and who can make a new one?

He can't switch it back on. Once a company enrolls in centralized management with a Claude Enterprise organization, admins of individual organizations can't turn a disabled key back on. As for a new one, a parent organization owner can create Compliance API keys that work across every organization, while individual organization admins no longer can. Marcus's route is to ask a parent organization owner for the key.